**Adding a page of text to an existing PDF in JavaScript**

Turning `input.pdf` into `modified.pdf`, with one extra 600 by 400 page that carries a line of text, is the goal of an example in the pdf skill reference of Anthropic's claude-agent-sdk-demos research agent. File input and output go through `fs`. Loading and saving are awaited, while counting pages, adding the page and drawing text are not. The text options set its position and size.

```javascript
const existingPdfBytes = fs.readFileSync('input.pdf');
const pdfDoc = await PDFDocument.load(existingPdfBytes);
const pageCount = pdfDoc.getPageCount();
const newPage = pdfDoc.addPage([600, 400]);
newPage.drawText('Added by pdf-lib', { x: 100, y: 300, size: 16 });
const pdfBytes = await pdfDoc.save();
fs.writeFileSync('modified.pdf', pdfBytes);
```

`PDFDocument` here is imported from pdf-lib.